**Can pip pull the Anthropic Python SDK straight from its GitHub repo instead of a published release?**

It can. The CONTRIBUTING.md of the anthropics/anthropic-sdk-python repository gives this command for installing the Anthropic SDK for Python from source via git:

```sh
$ pip install git+ssh://git@github.com/anthropics/anthropic-sdk-python.git
```

The `git+ssh://` prefix in the URL points pip at the GitHub repository over SSH. This is one of the ways the contributing guide offers for using the repository from source; it also describes building the package yourself and installing the resulting wheel file.